"Building with the Claude API", the Claude Academy course on working with Anthropic models through the Claude API, is made up of 67 lessons and 8 quizzes. Its listed length is 9 hours, and it offers a completion badge. The course is flagged as retiring soon, which matters to anyone scheduling time to work through those lessons and quizzes.